**Q: Our build pipeline has no browser. I assume that rules out the QuickDesign CLI, since logging in needs the browser handshake?**

It doesn't rule it out. For CI, the QuickDesign CLI (`@quickdesign/cli`) can skip the browser entirely and authenticate with a Supabase JWT (JSON Web Token). There are three ways to supply it: set the `QUICKDESIGN_TOKEN` environment variable in front of a command, pass the token to `login` with `--token`, or pipe it in on standard input with `--token-stdin`.

```bash
QUICKDESIGN_TOKEN=<supabase-jwt> quickdesign spy brands
# or
quickdesign login --token <supabase-jwt>
# or
cat my-token.txt | quickdesign login --token-stdin
```

Among its CI flags, `login` also accepts `--timeout <ms>`, which takes a value in milliseconds.